**Q: So a missing flow-down on liability gets the red rating in vendor-ai-review, while partial flow-down only gets yellow?**

That matches the rule. In the flow-down test of the `vendor-ai-review` skill, from Anthropic's claude-for-legal repository, the last step assigns a severity to the gap. Flow-down here means contract language that passes a vendor's commitments on to the providers and subprocessors beneath it. The skill rates the gap 🔴 when the term is training-on-data or liability and there is no flow-down. It rates the gap 🟡 when the term is less sensitive or when there is partial flow-down. Red therefore needs both conditions, one of those two terms and a complete absence of flow-down, while either of the yellow conditions is enough for 🟡.